**Q: Can I set `condition = "true"` on an `anthropic_federation_rule` for a quick test?**

No. A constant-true expression such as `true` is rejected with a 400.

In the Anthropic Terraform provider's federation rule resource, `match.condition` is a String containing a CEL expression over the JWT's claims. It exists for logic that the structural fields of `match` (`audience`, `claims` and `subject_prefix`) can't express, and it is also the way to match claims whose values aren't strings. Two constraints apply besides the ban on constant-true expressions: the expression must evaluate to a boolean, and the only variable it may reference is `claims`.